Short replies to quick factual lookups and far longer replies to open-ended analytical questions can come from the same model under the same setup. That variation is expected behavior in Claude Opus 4.8, which calibrates length to its own judgment of task complexity and does not hold to one preset level of wordiness. Applications built around a specific style or verbosity may therefore need prompt adjustments to get the output they depend on.